When the support agent in Anthropic's agent-sdk-workshop customer-support breakout simply grants whatever the customer requests, the cause traces back to missing investigation steps in its system prompt. Ticket T-1050 makes the effect visible: the customer demands a refund for a charge that is actually valid, and the agent pays it without checking the account. No instruction told it to look anything up, so it equated helping with complying. The vague instruction at fault is "be helpful."